Local files that Claude works with are processed on Anthropic's servers, and the route to those files is the Claude Desktop app, which has to be open for Claude to reach them. Finished deliverables, such as a presentation or a workbook, travel back to the computer by the same route. These conditions apply to a Claude Cowork task that was started from the Claude Desktop app.